Hana wants full control over what happens after a safety classifier blocks a Claude Fable 5 request, so she writes the retry by hand in Python. She also wants the cached prompt prefix billed at the cache-read rate on Claude Opus 4.8.

That calls for redeeming the fallback credit token manually with the Anthropic Python SDK. She reads it from `stop_details` and attaches it only when it is not `None`, since it exists only if the blocked request had a billable cached prefix:

```python
credit = getattr(blocked_response.stop_details, "fallback_credit_token", None)

if credit is not None:
    retry = client.beta.messages.create(
        model="claude-opus-4-8",
        max_tokens=1024,
        messages=messages,
        betas=["fallback-credit-2026-06-01"],
        extra_body={"fallback_credit_token": credit},
    )
```

Without a token, she makes the call with no `betas` or `extra_body`. Any `system` and `tools` from the blocked request must be passed again, identical, as must `messages`. This pattern applies only when server-side fallback is not in use, and the token lasts 5 minutes within the same organization and workspace.